An organization that develops its own models can build guards that watch both input and output. These guards are specifically trained large language models, produced by applying mitigation techniques during training. The example of such a technique given in Anthropic's guide "Zero Trust for AI agents" is constitutional classifiers, and the guide points readers to Anthropic's website for its research on their effectiveness.